A search page in a hotel booking app has become sluggish, and Lena, the database administrator on call, traces the delay to one Couchbase query. She created an index for that query, yet it seems to be ignored.

The Couchbase plugin for Claude includes a skill for this, `couchbase-query-optimizer`. Its description in the Claude marketplace reads "Diagnose and tune slow Couchbase SQL++ / N1QL queries," SQL++ and N1QL being the names it gives for the query language.

The description also says when the skill applies. It is to be used whenever the user asks about query performance, slow queries, EXPLAIN plans, or why an index isn't being used, and it names IntersectScan and PrimaryScan among the topics as well. Lena's problem matches two of these directly: her query is slow and her index goes unused. She can bring the query to Claude with the plugin added and ask about both.